**Q: New hire here. People keep saying "EFS" in meetings about our Claude setup. Could someone give me the parts list, plus any catch?**

EFS stands for Enterprise Frontier Safeguards, a beta offering that provides Zero Data Retention (ZDR) to eligible organizations using Claude's most capable models. Anthropic doesn't retain your prompts and responses.

It has two parts:

- **Customer-owned storage:** Sealed Safety Data is written to storage that belongs to your organization.
- **Review of Safety Cases:** people at your organization do this review.

The catch is scope. Coverage extends to Messages API requests in a workspace configured for EFS. Data that Claude Platform features store for their own use, such as Files API uploads or Batch API results, sits outside it.